A developer at a museum writes a downloader that copies images and catalog files out of curators' claude.ai chats. She wants to stream each file to disk, recover its name, and confirm that it arrived intact.

The Compliance API's file content endpoint, for Claude Enterprise organizations, sends a chunked binary response whose headers cover these needs. `Transfer-Encoding: chunked` is always set. The name arrives as `Content-Disposition: attachment; filename*=utf-8''<percent-encoded filename>`, the RFC 5987 extended form. Every file name uses that form, including plain ASCII names, so her code should always decode `filename*`.

`Content-MD5` carries the MD5 digest of the served bytes, base64-encoded as RFC 1864 specifies, which she can compare with a digest of what she saved. `Content-Type` gives the MIME type recorded for the stored content. For a document stored as extracted text, it can still name the original document format.